**Q: I've used a few integrations before and like to know what can modify my data before I turn anything on. In the Airtable connector for Claude, which tools write and which ones only look things up?**

Of the 12 tools on the Airtable connector's Claude marketplace listing, six create or change data: `create_field`, `create_records_for_table`, `create_table`, `update_field`, `update_records_for_table` and `update_table`. Going by their names, they form create and update pairs for fields, records and tables.

The tools for finding and reading data include `list_bases`, `search_bases`, `list_tables_for_base`, `get_table_schema` and `list_records_for_table`. These names cover bases, the tables within a base, a table's schema and a table's records. The one remaining tool on the list is `ping`.